Policies for a climbing-gym franchise were exported from a wiki under names like `doc2.md` and `docs/file1.md`. The front-desk assistant built on them has to find the right one among thirty, and the names reveal nothing.

These files sit in an Agent Skill, a folder that Claude navigates like a filesystem and reads on demand. Two authoring habits help with discovery:

* **Descriptive names:** a name should indicate the content, so `form_validation_rules.md` is preferred to `doc2.md`.
* **Directories by domain or feature:** `reference/finance.md` and `reference/sales.md` are good, while `docs/file1.md` and `docs/file2.md` are bad.

For the gym, that could mean `reference/memberships.md`, `reference/classes.md`, and `reference/equipment_rental.md`, with `SKILL.md`, the Skill's main instruction file, pointing to each. The developer can confirm the new layout by trying real front-desk questions.